Eight groups organize everything a law student can adjust in Anthropic's law-student plugin. One, integrations, covers the status of document storage and any flashcard app, plus fallbacks. The other seven are study workflow, seed materials, bar prep, outline preferences, learning style, current classes and the student profile. Claude presents them together as the "customizable map" when the student runs `/law-student:customize`, a skill in the claude-for-legal GitHub repository.